A team comparing Anthropic's highly capable models for a complex task will find one feature that does not separate them, because it is on at all times in each. Moving from Claude Opus 5.6 to Claude Fable 5.2 keeps it active, and so does using Claude Mythos 5.2 as a verified organization. The feature that is always on across these three Claude models is adaptive thinking.